**SigV4 authentication for vault credentials on Claude Platform on AWS**

AWS SigV4 is the request-signing method that the curl example for creating a Managed Agents vault credential (beta) uses on Claude Platform on AWS, in place of an Anthropic API key. Three curl arguments handle it: `--aws-sigv4` turns on signing with a string that includes the region and `aws-external-anthropic`, `--user` supplies the access key ID and secret access key, and the `x-amz-security-token` header carries the session token.

```bash
--aws-sigv4 "aws:amz:$AWS_REGION:aws-external-anthropic" \
--user "$AWS_ACCESS_KEY_ID:$AWS_SECRET_ACCESS_KEY" \
-H "x-amz-security-token: $AWS_SESSION_TOKEN"
```